**I've clicked all over the Claude Console looking for a switch to turn off models for my team's Claude Code. Where is it? We aren't on Enterprise and log in through the Anthropic API.**

You won't find one, because the Claude Console has no control for restricting models. Disabling models from an admin console is a Claude Enterprise feature in claude.ai. Organizations without that plan, including those whose members authenticate through the Anthropic API, use managed settings instead. List the permitted models in `availableModels`, and add `enforceAvailableModels` so the allowlist also covers the Default option in the `/model` picker:

```json
{
  "availableModels": ["sonnet", "haiku"],
  "enforceAvailableModels": true
}
```

Keep at least one listed model that every member can use.